In Anthropic's Python SDK, the `list` method under `client.organization.plugins` returns a Claude Enterprise organization's plugins through the Plugins API. Passing `owner_type="organization"` selects plugins in the organization's own marketplaces (containers of plugins), newest first.

```python
import anthropic

client = anthropic.Anthropic()

plugins = client.organization.plugins.list(owner_type="organization", limit=20)

for plugin in plugins:
    print(f"{plugin.id}: {plugin.name}")
```

The loop requests further pages by itself, so `limit=20` is the page size and not a cap on the total. `ANTHROPIC_API_KEY` holds an Enterprise Admin API key with a read scope such as `read:plugins`. Claude Console organizations and organizations with HIPAA readiness enabled cannot use this API.